Saves finish sooner when Claude does not have to type out everything that a file contains. For files going to SharePoint or OneDrive, the Claude app can now supply those contents instead of Claude writing them all out. Anthropic's Claude changelog describes this improvement in the entry "Claude now saves files to SharePoint and OneDrive faster".